A permit coordinator opens a shared inbox each morning to a pile of utility messages and asks whether software could sort them and act on them, not just file them. Freedom Forever, the residential solar installer, built a permit email processing agent on Claude Agent SDK for this job, and it is the company's highest-volume deployment. In its first month of production the agent processed approximately 19,000 emails, handling communications from hundreds of utility companies. It works in three steps. First it categorizes each incoming message, with categories that include inspection communications, receipt confirmations, payment requirements, correction requests and more. Then it extracts the relevant data from the message. Finally it takes the appropriate action. These figures come from Anthropic's case study on Freedom Forever.